Eleven add-ons are recorded in the release log of a veterinary clinic chain, yet the list fetched from its Claude Enterprise organization holds nineteen. The developer suspects duplicate uploads from the build pipeline and starts drafting a cleanup that deletes anything missing from the log.

The extra entries need not be a bug. Members and administrators can add plugins directly in claude.ai, so the inventory that the Plugins API returns from `GET /v1/organizations/plugins` might include plugins that no pipeline created. A clinic manager's appointment-reminder plugin could be one of the eight.

A safer job reports unknown plugins instead of calling `DELETE /v1/organizations/plugins/{plugin_id}` on them. Listed plugin objects carry fields such as `owner`, `created_by` and `marketplace_id`, which the report can print for a person to review. Listing needs an Enterprise Admin API key and accepts the `read:plugins` scope.